**Our repo already has an `anthropic_workspace` block. Can I add the Claude Tag instructions for Slack there?**

No, the word "workspace" means two different things here. In the Anthropic Terraform provider, `anthropic_workspace` manages a Claude Platform workspace, and it is unrelated to Slack and to Claude Tag.

A Slack workspace's Claude Tag settings, `instructions` among them, go in `anthropic_beta_claude_tag_slack_workspace`, which takes the workspace's `slws_` Claude Tag ID in `id`. Be careful when you add it: that resource's first apply clears any of `enabled`, `instructions`, `model`, `environment_id` and `guest_policy` that you leave out, so import the workspace first to see and keep the stored values. The Claude Tag API is in beta and restricted to Claude Enterprise organizations.